# Worked example: a scheduled upload to Google Drive with the approval lifetime at `0`

An organization runs Claude Desktop on 3P 20.24353.0. Its `managedMcpServers` list, which holds the connectors deployed to users' devices, includes Google's Drive server. `mcpFileUploadsEnabled` is `true`, and `mcpScheduledTaskApprovalLifetimeDays` is `0`. Priya has a scheduled task that uploads a weekly report to a Drive folder.

**Week one: Priya is away.** A value of `0` means that no approval counts. Nobody attends the run, so the report is not sent.

**Week two: Priya is at her computer.** Claude Desktop 20.10192.0 and later let a user who is present allow files during the run, whatever value the key has. Priya allows the upload tool's call. Because that call sends a file, Claude goes on to ask about the file itself, a question it skips when the approval prompt already showed the file. Priya says yes, and the report goes out.

**Week three: Priya allows the call, then leaves for a meeting.** The question about the file stays unanswered. After five minutes without an answer, Claude does not exchange the file.

A separate feature concerns who can read the destination. In Claude Desktop 20.24353.0 or later, when `managedMcpServers` has a Google Drive or Gmail server, Claude can check whether people outside the organization can read a Drive file or folder before writing to it, or would receive an email before sending it. Priya sees no prompt for the lookup: Claude Desktop reads the item's sharing list in Google Drive and can list up to ten of her own files without asking her. It uses only those Google Drive tools that Claude may also use without asking.